Testing her school's new study bot, algebra teacher Lucía types "How do I solve 5x + 2 = 3 for x?" and gets the entire worked solution at once. It is accurate, but a student could copy it without thinking.

That result comes from calling the Claude API with no system prompt, which is the plain string of guidance passed in the `system` parameter of `client.messages.create`. Without one, Claude gives a complete step-by-step solution immediately. That may be helpful, but it doesn't encourage the student to reason through the problem.

The school's developer adds a tutor role in Python:

```python
client.messages.create(
    model=model,
    messages=messages,
    max_tokens=1000,
    system="""
You are a patient math tutor.
Do not directly answer a student's questions.
Guide them to a solution step by step.
"""
)
```

Claude now asks guiding questions instead, such as "What do you think would be a good first step to isolate x?"